Once Claude Desktop works with Claude for Government on one test machine, an administrator can generate files for the agency's device management system from the same configuration window. Two checks apply. The **Trust bootstrap-delivered settings** switch under **Source** should be off first, which keeps it out of the files. The resulting profile has to include the keys required for fleet deployment before it is pushed, namely `bootstrapUrl`, `disableDeploymentModeChooser` set to `true`, and `deploymentMode` set to `3p` (required from Claude Desktop 4.16336.0 on). The menu that creates the files is **Export**.